`client.messages().create(params).await?` is the Anthropic Rust SDK call that sends a request to Claude, here through Amazon Bedrock's `bedrock-runtime` endpoint. It runs inside an async `main` marked `#[tokio::main]` that returns `anthropic::Result<()>`. The client draws on the default AWS credential providers, and its `anthropic-version` header is required for models numbered 4.6 or lower, such as Claude Opus 4.6.

```rust
use anthropic::{
    platforms::bedrock,
    types::messages::{MessageCreateParams, MessageParam},
};

#[tokio::main]
async fn main() -> anthropic::Result<()> {
    let client = bedrock::ClientBuilder::from_env()
        .region("us-west-2")
        .default_header("anthropic-version", "bedrock-2023-05-31")
        .build()?;

    let params = MessageCreateParams::builder()
        .model("global.anthropic.claude-opus-4-6-v1")
        .max_tokens(256)
        .messages([MessageParam::user("Hello, world")])
        .build();
    let message = client.messages().create(params).await?;
    println!("{}", message.text());
    Ok(())
}
```